**Set and Remove Plugin Installation Setting (Claude API)**

Set Plugin Installation Setting and Remove Plugin Installation Setting share one path and act on an organization-owned Plugin. An installation setting says which members the Plugin is for. `POST` sets or changes the setting for the whole organization or for one RBAC Group. `DELETE` removes the Plugin's own setting, again for the whole organization or for a single RBAC Group.

```
POST /v1/organizations/plugins/{plugin_id}/installation_settings/{target}
DELETE /v1/organizations/plugins/{plugin_id}/installation_settings/{target}
```